Starting an `ant beta:worker` process that polls your own Managed Agents server raises the question of which secret to give it. The worker has to reach one environment's work queue and that environment's sessions. Model calls are the server's job, so you can leave the inference credential out of the worker's setup. In self-hosted Claude Managed Agents, the credential that covers what a polling worker needs is the environment key.